**We're about to turn on another Claude product in our Claude Enterprise deployment. Do I have to redo our whole admin setup from scratch?**

Usually you don't. When a new Claude product arrives, most of your Claude Enterprise structure carries over unchanged, because you built it around your organization's objectives rather than around whichever products existed at the time. Five pieces typically stay as they are: your organization boundary, your groups and roles, your governance posture, your caps, and your visibility pieces.

Treat that as the typical outcome and not as a guarantee. Go back through those five settings and compare each one against anything that is new about the surface you are adding.